**Q: Our harness writes `case_id` on every line of `results.jsonl`, but a teammate's hillclimb runs use `prompt_id`. Must we rename the key before building a report?**

No renaming is needed with the built-in hillclimb adapter. `adapter.load()` is forgiving about on-disk input, and in `results.jsonl` it accepts the case id under any of three spellings: `prompt_id`, `id` or `case_id`. Your files and your teammate's both qualify.

It helps to keep input and output apart. The hillclimb v2 schema describes what the adapter produces, which is the `state.json` handed to the renderer that builds `report.html`. It is not a description of what the adapter requires from the files in your run directory.